**Hex colors for pending, approved and rejected lines**

Amber `#bf8700`, green `#1a7f37` and red `#cf222e` mark pending, approved and rejected suggestions on reviewed document lines. The amber is set as a 3px solid left border on `.doc-line.has-suggestion`, while `.doc-line.approved` and `.doc-line.rejected` change the border color. All three backgrounds are tinted at 0.08 alpha, and rejected lines also fade:

```css
.doc-line.rejected {
  border-left-color: #cf222e;  /* red */
  background: rgba(207, 34, 46, 0.08);
  opacity: 0.6;
}
```

These values come from the stylesheet in the document-critique template of Anthropic's playground plugin.